A support engineer named Deepak uses an agent built with the TypeScript Agent SDK to investigate customer tickets. He wants to mark certain conversations as needing another look, and to remove that mark once the ticket closes.

The function for this is `tagSession(sessionId: string, tag: string | null, options?: SessionMutationOptions): Promise<void>`. It tags the session that has the given UUID. The `tag` argument is required, but it accepts two kinds of value: a string sets the tag, and `null` clears it.

```typescript
import { tagSession } from "@anthropic-ai/claude-agent-sdk";

async function markForFollowUp(sessionId: string) {
  await tagSession(sessionId, "follow-up");
}

async function markClosed(sessionId: string) {
  await tagSession(sessionId, null);
}
```

When Deepak later calls `listSessions()`, which lists past sessions with light metadata, each result has a `tag` property holding the user-set tag.